**One-time redemptions need server-side enforcement**

Consider an MCP tool that performs a one-time redemption after collecting input from the user. The same user could submit the same retry twice before the state expires, and checks on principal, expiry and request identity would pass both times. For this reason the 2026-07-28 specification makes the server itself responsible for guaranteeing at-most-once consumption, at MUST level. The requirement applies to the `requestState` value in Multi Round-Trip Requests (MRTR) whenever it may be used no more than once.